**Q: I'm new on call and one of the Claude Code orchestrator queue alerts just fired. Where do I look first?**

That depends on which alert it is. Both concern on-demand runners in Claude Code self-hosted environments (public beta, Team and Enterprise plans), where the orchestrator starts runners as sessions queue.

For `ClaudeOrchestratorSessionsWaiting`, begin with `claude_code_self_hosted_orchestrator_spawn_hooks_total`, the count of spawn-runner hook runs, broken down by result. After that, look for runner workloads that don't start.

For `ClaudeOrchestratorQueueWaitHigh`, first see whether `ClaudeOrchestratorDisconnected` is firing, which means the orchestrator cannot reach the Anthropic control plane. Then check `claude_code_self_hosted_orchestrator_spawn_hooks_total` by result, along with `claude_code_self_hosted_orchestrator_spawn_hook_duration_seconds`.